**The problem math-olympiad targets**

math-olympiad, the competition math plugin for Claude Code in Anthropic's `claude-plugins-official` marketplace, is built around one stated problem. Its README puts it in a short sentence: "Self-verification gets fooled." The explanation it gives is that a verifier able to see the solver's reasoning is biased toward agreement, so it tends to accept the solution it is supposed to be testing.